After a rebrand, a fitness-coaching startup is renaming everything, and a pull request proposes changing one label in the agent server's login settings from `okta` to `corp-login`. Coaches and engineers have been creating workout-plan agents under their own logins for weeks.

The reviewer should reject that line. The label is the `name` field of an `auth.issuers` entry, which describes an identity provider for single sign-on on a self-hosted Claude Managed Agents server:

```yaml
auth:
  issuers:
    - name: okta
      issuer_url: https://login.example.com/oauth2/default
```

`name` does two jobs. It identifies the issuer in log lines, and the server stores it as part of the creator of each resource. The second job is why it has to stay fixed once people have created resources. Callers with the `developer` or `user` role see and change only what they themselves created, so the creator record matters. The time to pick the value carefully is before anyone creates a resource.